Every night at two, an old server in a grocery chain's office fires a cron job that launches an inventory-reconciliation agent for each store. The runs share one working machine, and the developer wants each store's run in a separate container. She also wants to retire the cron server.

Two AWS services that work with Claude Managed Agents on Amazon Bedrock (beta) address these wishes. Amazon Bedrock AgentCore Runtime executes the agent's built-in tools inside her AWS account, and every session gets a container of its own. Starting one session per store therefore yields one container per store. To use it, she sets the session's `environment_id` to the ARN of her AgentCore Runtime or one of its endpoints.

For the nightly trigger, Amazon EventBridge Scheduler can start sessions on a schedule, which takes over the job that cron was doing.